**A permitted fallback where the credit may go unused**

A refused Claude Sonnet 5.5 conversation might hold a `system` message within `messages`, or a message that sets per-message effort. Its one permitted fallback supports neither. So the retry you write omits those messages and goes out without a fallback credit token, while your stored history retains the `system` messages. The model with these two gaps is Claude Sonnet 5 (`claude-sonnet-5`).